Rahul maintains a small Model Context Protocol (MCP) server that pulls support tickets from his company's tracker. He wants the server to get a one-line summary of each ticket, and he would like the application connected to his server to run the model call on the server's behalf.

MCP has a request for this, called sampling. In specification version 2026-07-28 it is `CreateMessageRequest`, sent from the server to the client and asking the client to sample an LLM. It carries `method: "sampling/createMessage"` and a required `params` object of type `CreateMessageRequestParams`:

```json
{
  "method": "sampling/createMessage",
  "params": {
    "messages": [
      {
        "role": "user",
        "content": { "type": "text", "text": "Summarize this ticket in one line: printer on floor 3 jams daily." }
      }
    ],
    "maxTokens": 100
  }
}
```

Rahul should know that sampling is deprecated as of protocol version 2026-07-28 (SEP-2577), though it remains in the specification for at least twelve months.